Naming models explicitly can rescue some requests that never fell back, but not all. On the Claude API's server-side fallback beta, which retries refusals on a different model, a refusal may come back unretried because no recommended model accessible to you exists for its category. That happens with `fallbacks` set to `"default"`, and writing out the requested model's permitted fallback models, if it has any, is the thing to try. Other refusals are never retried at all, because they belong to an excluded category.